Sealed Safety Data is the name for encrypted copies of prompts and responses under Enterprise Frontier Safeguards (EFS), which launched in beta on November 23, 2026. EFS is Zero Data Retention (ZDR) for eligible organizations that use Claude's most capable models. Anthropic doesn't retain the prompts and responses, and the encrypted copies go to a bucket in the organization's own cloud account. One exception applies: a workspace on Anthropic-managed storage isn't on EFS, because Anthropic stores that workspace's Sealed Safety Data.